**Q: Is Windsor.ai for Claude just a free trial that needs my card up front?**

No. According to the Windsor.ai plugin listing in the Claude marketplace, there is a free-forever plan that covers 1 data source and requires no credit card. A data source is a connected platform such as Meta Ads or Google Analytics 4. Connecting more than one requires a paid plan, and the listing gives the starting price as $19/month, billed annually, for 3 sources. Comparing Meta Ads spend with Shopify revenue involves two sources, which exceeds the free plan's single source.